**Remote Control and cloud sessions in Claude Code**

Remote Control and cloud sessions are two Claude Code features that share the claude.ai/code interface. The key difference between them is where the session runs. Remote Control executes on your own machine, so your local MCP servers, tools, and project configuration stay available while you work from another device. A cloud session executes on cloud infrastructure, which is Anthropic-managed by default. Remote Control is available on Pro, Max, Ultra, Team, and Enterprise plans, and API keys are not supported for it.